A surveying firm's Python service sets up an agent session each morning for the day's field data. The developer holds a `session` object and wants a first smoke test: have the agent say what files it can see. She searches for a "run" or "start" method to call.

In Claude Managed Agents (beta), tasks are handed to an existing session as events. A `user.message` event carries the instruction and starts the work:

```python
client.beta.sessions.events.send(
    session.id,
    events=[
        {
            "type": "user.message",
            "content": [
                {"type": "text", "text": "List the files in the working directory."}
            ],
        },
    ],
)
```

If she knows the task at creation time, the same first event can go in the create request through `initial_events` (`initialEvents` in Java and PHP, `InitialEvents` in C# and Go). On Amazon Bedrock, most session samples need changes.